An Amazon Bedrock memory store can have an ARN of its own that stays the same permanently, and it should not be mistaken for an IAM role's ARN. A store may have been created without one, in which case Terraform reports null. The Anthropic Terraform provider surfaces this value through the read-only `resource_arn` attribute of `anthropic_beta_bedrock_memory_store`.